**Which memory events leave a record in a Claude organization**

An owner switching an org-level memory toggle on or off leaves a record, while a user editing their own memory does not. Access to the memory synthesis (Claude's summary across chats) falls under the standard logging used for conversation access. For organizations on Claude's legacy memory, these records come from audit logging, which Enterprise plans have and Team plans do not.